Empirical evaluation, as practiced in the Claude Cookbook guide "Classification with Claude," means measuring a prompt's performance at every step instead of trusting intuition about what should work. The guide scored each version of its insurance ticket classifier on the same test set, from a random baseline through a simple prompt, RAG (retrieved similar examples added to the prompt), and RAG with chain-of-thought (step-by-step reasoning before the label). Those measurements revealed exactly which techniques added value and by how much.